**Q: We'd like to add and remove tools partway through a Claude conversation from our Ruby service. A colleague says everything for that landed in a single SDK release. True?**

Not quite, because it came across two releases of the Anthropic Ruby SDK. Version 1.59.0, dated 2026-07-24, added tool addition/removal blocks and `tool_change` events. Version 1.60.0 followed on 2026-08-06 and added the `mid-conversation-tool-changes-2026-07-01` beta.

A service on 1.59.0 has the blocks and events but predates the release that added that beta value. Upgrading to 1.60.0 or later gives you both pieces. The date inside the beta's name, 2026-07-01, is part of the identifier and is earlier than the date on which the Ruby SDK added it.